Igor Ostrovsky, CTO and co-founder at Augment Code, described in Anthropic's case study why context matters in enterprise codebases with millions of interdependent lines of code. He said, "You can't write a line of code without understanding that context. We built an AI system that combines large language models with deep knowledge of an organization's code, enabling developers to write, document, debug, and maintain software more efficiently." Augment uses Claude on Google Cloud.